Priya is building an internal dashboard that shows her organization's telemetry export targets a screenful at a time. Her first draft sends page numbers such as 2 and 3 for the "next" button, which is how her other services work.

The Claude API's List Telemetry Destinations endpoint (`GET /v1/organizations/telemetry_destinations`) pages by cursor instead. Its `page` query parameter takes an opaque string, meaning a value the client passes back as received and does not construct. That string comes from the `next_page` field of a previous response. For the first screen, Priya leaves `page` out entirely. For each later screen, she sends the cursor she stored, shown here as `$NEXT_PAGE`:

```bash
curl -G https://api.anthropic.com/v1/organizations/telemetry_destinations \
    --data-urlencode "page=$NEXT_PAGE" \
    -H 'anthropic-version: 2026-10-21' \
    -H "Authorization: Bearer $ANTHROPIC_API_KEY"
```